Dmitri maintains an agent that triages bug reports through the Claude API. To guess when its conversation is getting too large, he has been counting characters in his message list, and he doesn't trust the result.

The number he needs comes back with each response. The response's `usage` field contains `input_tokens` and `output_tokens`, and he adds the two. The next request repeats the last request and adds Claude's reply, so that total is roughly how big the next request will be. It is an estimate rather than an exact count.

This total is the trigger for server-side compaction, the beta feature (header `compact-2026-09-04`) that replaces older messages with a summary Claude writes. Dmitri computes the sum after each response and asks for a summary when it passes a limit he chooses, set well below the context window.